**Q: For a simple "hello" from my bot, I believe the Zoom plugin's chatbot example leaves out the title and sends only a body. Is that so?**

Yes. In the chatbot example of the partner-built Zoom plugin for Claude (anthropics/knowledge-work-plugins), a message's `content` has an optional `head`, whose `text` is a title, and a `body` array of elements that each declare a `type`. Plain text needs only one element of type `message`, so `sendTextMessage` omits `head` entirely. It calls `sendChatbotMessage`, which posts the content to Zoom, after `sanitizeMessage` cleans the text and limits it to 4096 characters:

```javascript
async function sendTextMessage(toJid, accountId, text) {
  return sendChatbotMessage(toJid, accountId, {
    body: [
      { type: 'message', text: sanitizeMessage(text) }
    ]
  });
}
```